Priya is a backend engineer who started using Claude Code a few months ago. Her manager has noticed and asked her to help the other twelve people in the payments group try it too. She knows how she works with the tool herself, but she has never been the person who makes the case for something inside a company, and she is unsure where to begin.

The resource made for someone in her position is the Claude Code Champion kit. It is a playbook for engineers who advocate Claude Code internally, meaning within their own organization, which is exactly the role her manager has handed her. Priya can read it on claude.dev at https://claude.dev/champion-kit/ before she plans her first conversation with the group.